Ana, a release manager, has two requests for the plugin her team uses in Claude Code: refresh a status after each shell command, and check permissions when work begins.

Both appear in the advanced example plugin of the plugin-structure skill, found in the plugin-dev plugin of Anthropic's claude-plugins-official repository. A `PostToolUse` command hook, which follows tool use, is matched to `Bash` and runs `hooks/scripts/workflow/update-status.sh` with `"timeout": 15`. A `SessionStart` command hook uses the catch-all matcher `".*"` and runs `hooks/scripts/security/validate-permissions.sh` with `"timeout": 20`.

```json
"PostToolUse": [
  {
    "matcher": "Bash",
    "hooks": [
      {
        "type": "command",
        "command": "bash ${CLAUDE_PLUGIN_ROOT}/hooks/scripts/workflow/update-status.sh",
        "timeout": 15
      }
    ]
  }
],
"SessionStart": [
  {
    "matcher": ".*",
    "hooks": [
      {
        "type": "command",
        "command": "bash ${CLAUDE_PLUGIN_ROOT}/hooks/scripts/security/validate-permissions.sh",
        "timeout": 20
      }
    ]
  }
]
```

Both entries belong in the plugin's `hooks/hooks.json`.